An estate agent named Dario asks for a panel in his agency's internal tool that shows only his own text conversations, listed in descending order. The agency's freelance programmer checks what Zoom Phone offers for one person.

Two user-level SMS session endpoints appear in the Zoom Phone API inventory that ships with the partner-built Zoom plugin for Claude:

```
GET /phone/users/{userId}/sms/sessions        userSmsSession
GET /phone/users/{userId}/sms/sessions/sync   GetSmsSessions
```

The shorter path gets a user's SMS sessions. The path ending in `/sync` is summarized as "List user's SMS sessions in descending order", which matches Dario's request. The programmer therefore calls `GetSmsSessions`, with Dario's ID in place of `{userId}`. The operation IDs differ in capitalization: `userSmsSession` starts with a lowercase letter and `GetSmsSessions` with a capital.